# The shape of a federation rule object

When you call List Federation Rules, a beta organization endpoint of the Claude API at `GET /v1/organizations/federation_rules`, each workload identity federation rule arrives as a JSON object. The endpoint's example response shows the fields, with placeholder text for many values. This excerpt omits the timestamp and actor fields:

```json
{
  "id": "fdrl_01SDCCSbTxrXDpWc1phhtcfK",
  "type": "federation_rule",
  "name": "prod-deploy-pipeline",
  "description": "description",
  "attributes": { "foo": "string" },
  "issuer_id": "issuer_id",
  "issuer_name": "issuer_name",
  "match": {
    "audience": "audience",
    "claims": { "foo": "string" },
    "condition": "condition",
    "subject_prefix": "subject_prefix"
  },
  "target": {
    "service_account_id": "svac_01SDCCSbTxrXDpWc1phhtcfK",
    "type": "service_account",
    "service_account_name": "service_account_name"
  },
  "oauth_scope": "oauth_scope",
  "token_lifetime_seconds": 0,
  "applies_to_all_workspaces": true,
  "workspace_id": "workspace_id",
  "workspace_ids": ["string"]
}
```

At the top level, the rule identifies itself with a `type` of `"federation_rule"` and an `id` that starts with `fdrl_`. Beside those are `name`, `description`, `attributes`, the issuer pair `issuer_id` and `issuer_name`, `oauth_scope`, and `token_lifetime_seconds`.

Two fields hold nested objects with named members. The `match` object has four: `audience`, `condition`, `subject_prefix`, and `claims`, the last of which is itself an object whose values are strings. The `target` object has its own `type`, shown as `"service_account"`, plus `service_account_name` and a `service_account_id` that starts with `svac_`. The two prefixes tell the IDs apart: `fdrl_` marks the rule, and `svac_` marks the service account.

Three fields concern workspaces, and each has a different JSON type. `applies_to_all_workspaces` is a boolean, the singular `workspace_id` is a string, and the plural `workspace_ids` is an array of strings.